Some runs of a genealogy archive's file-organizing agent cost far more than others, though the user's instruction is always a single sentence. In the expensive runs, Claude listed enormous folders, printed a long census transcription, or hit a stream of permission errors.

The agent uses the bash tool on the Claude API, and that tool's fixed definition overhead is only part of its token cost. The definition adds 244 input tokens on Claude 4.6 and earlier models, or 325 on Claude 4.7 and later models and Claude Mythos Preview. Additional tokens are consumed by three things: command output on stdout and stderr, error messages, and large file contents. Those account for the variation between runs. To find where the tokens went, the developer should look at how much text each command returned, counting failed commands as well as successful ones.